An e-commerce catalog tool sleeps for a few seconds after starting each agent job, because its author fears that the opening messages may not be saved yet. She also wonders whether those messages follow special formatting rules.

Her jobs use `initial_events`, the events passed when creating a session in Claude Managed Agents (beta). Each one is validated and persisted before the create response returns, in list order, with a server-assigned ID. Waiting for them to be saved serves no purpose, and she doesn't supply IDs.

The behavior is exactly as if she had posted the events to the send events endpoint immediately after creation, and the per-event content rules match that endpoint. A `user.define_outcome` event is likewise accepted under the same conditions as when it is sent to an existing session.